A wedding-planning service keeps venue brochures in a database column. To hand one to Claude, its Java code reads the bytes, writes a temporary file, uploads that path and then cleans up the temporary folder.

The detour through disk is unnecessary. An upload to the Claude Files API can start from a path, a stream or a byte array: besides `.file(Paths.get(...))`, `FileUploadParams.builder()` supports `.file(InputStream)` and `.file(byte[])`. In the example, `loadBrochure()` and `openBrochureStream()` are the service's own helpers.

```java
byte[] bytes = loadBrochure();
FileMetadata fromBytes = client.files().upload(
    FileUploadParams.builder()
        .file(bytes)
        .build());

InputStream stream = openBrochureStream();
FileMetadata fromStream = client.files().upload(
    FileUploadParams.builder()
        .file(stream)
        .build());
```

Either call returns a `FileMetadata`, whose `id()` is used to reference the brochure in a message. The Files API is out of beta; `client.files()` with no beta header needs Java SDK 2.56.0 or later.